`CLAUDE_CODE_USE_FOUNDRY=1` enables the Microsoft Foundry integration in Claude Code. Alongside it, identify your Azure resource in one of two ways: set `ANTHROPIC_FOUNDRY_RESOURCE` to the resource name, or set `ANTHROPIC_FOUNDRY_BASE_URL` to the full base URL. Replace `{resource}` with your resource name. In Bash or Zsh:

```bash
export CLAUDE_CODE_USE_FOUNDRY=1
export ANTHROPIC_FOUNDRY_RESOURCE={resource}
# Or provide the full base URL:
# export ANTHROPIC_FOUNDRY_BASE_URL=https://{resource}.services.ai.azure.com/anthropic
```

PowerShell sets the same variables with the `$env:NAME = "value"` form.